**Q: Our plant has no capability profile or cost history loaded. As I understand it, the claude-for-manufacturing intake form states those gaps in words instead of setting a flag. True?**

True. The intake form contract in Anthropic's claude-for-manufacturing plugin makes both caveats prose on the bid recommendation, not flags. When there is no capability profile, the recommendation is constraint-free and says so in `recommendation_reasoning`, the list of strings required whenever a recommendation is set. When there is no cost history, the recommendation is scored on capability and dates alone, and it says so in the same field.